**Is there a way to use my AWS security and operations agents from inside Claude Code, or do I have to keep switching tools?**

There is a plugin for that. AWS Agents for DevSecOps, listed in the Claude marketplace, brings your AWS Ops Agent and AWS Security Agent capabilities into Claude Code. You work with the two agents through conversational prompts, so you describe what you want in ordinary language and stay in your editor while the work happens. AWS Ops Agent covers the operations and release side, such as incident response and release testing, while AWS Security Agent covers code security scanning, penetration testing and vulnerability remediation.